A gift-finder agent looks up products across many shops and reads their pages before suggesting three presents. The API responses that come back are bulky, so the developer wrote a filter that strips out the search hits and page contents that Claude has already used.

The web search tool and web fetch tool gained a parameter for this on June 11, 2026. `response_inclusion` drops consumed result blocks from the API response, and it was designed for agentic workflows like this one. It came with a new version of each tool:

```
web search tool: web_search_20260318
web fetch tool:  web_fetch_20260318
```

Neither version required a beta header. Since the gift finder both searches and fetches, the developer moves both tools to these versions and uses `response_inclusion` in place of the hand-written filter.